A company is expanding into a new country, and its product lawyer updates the list of places where it operates. Her colleagues use other plugins from the same suite, and she wonders whether they need to repeat the edit.

The `/product-legal:customize` skill in claude-for-legal treats jurisdictions as a shared-profile change, along with company name, industry, practice setting and stage. Claude writes these to the shared file rather than the plugin's own config:

```
~/.claude/plugins/config/claude-for-legal/company-profile.md
```

The skill also has Claude note the reach of the edit: "This change affects all 12 plugins — any plugin that reads your jurisdiction footprint now sees [new value]." Any claude-for-legal plugin reading that file picks up the new jurisdiction, so she should weigh the change with all 12 in mind.